**Streaming latency and reply content in OpenAI-compatible traces**

How long did a streamed reply from the Claude API's `POST /v1/chat/completions` take to start? The OpenTelemetry span `anthropic.chat.completions.create` gives the wait in seconds, counted to the first chunk with content or a tool use, in `gen_ai.response.time_to_first_chunk`. Non-streaming responses leave that attribute off the span. The reply itself, limited to the text and the tool uses that the OpenAI-compatible endpoint sends back, goes into the content attribute `gen_ai.output.messages`, which otherwise follows the behavior of its counterpart on `anthropic.messages.create`.